Offered alongside the text editor tool, the Claude API's bash tool covers the running half of a coding task. The text editor tool lets Claude view and modify text files, while the bash tool lets Claude request shell commands that the developer's application executes. Used as a pair, Claude changes a file with the text editor tool and then asks, through the bash tool, for the command that runs that file.